A property-management app has a Claude agent that looks up repair tickets and books contractors. Lookups are harmless, while bookings cost money. The developer added "ask me before booking" to the prompt and hopes that it holds.

Permission policies in Claude Managed Agents fit this need. There are three policy types: `always_allow`, `always_ask` and `auto`. Because policies have per-tool config, the two tools can be treated differently. A natural split is `always_allow` for ticket lookups and `always_ask` for bookings.

The third type, `auto`, has three possible outcomes, so code that uses it should be ready for all three. The event fields related to permission policies are `evaluated_permission` and `evaluation`. If the booking tool is a custom tool, the developer should first read how policies apply to custom tools at `https://platform.claude.com/docs/en/managed-agents/permission-policies.md`, which also describes the `auto` outcomes.